Suppose an application needs to send long text together with images and get a long written answer back. That calls for a model with image input, a large context window and a high output ceiling. Claude Fable 5.1, a legacy Claude model, fits this shape: text and images go in, and text comes out. Its context window holds 1M tokens, and a synchronous Messages API response from it can run to 128K tokens.